**Worked example: a short-story writer takes stock**

Mara, an imagined fiction writer, is starting the Claude Academy course "AI Fluency for Creative Work." Its first lesson includes an exercise called the Starting Position Snapshot, which asks for three short pieces of writing about where the learner stands on AI.

The first piece is a gut stance of one paragraph, deliberately left unpolished. Mara writes: "Conflicted. I tried AI on a stuck scene and kept its version. It was fine. I haven't touched it since, but I think about it whenever a draft stalls."

Next she has to name which of the course's five concerns resonates most and identify the experience or fear behind it. She picks "settling for good enough" and points to that scene, which she accepted without attempting a rewrite of her own.

The third piece completes a fixed opening in one sentence. Hers reads: "By the end of this course, I want to be able to explain why AI does or does not belong in my drafting."

The lesson reflection then asks whether her current stance grew out of analysis, experience, or the surrounding discourse. Mara finds one experience and a good deal of discourse among other writers, with almost no analysis.

That finding connects to the central stance of the course. Learners begin with no AI use, and analysis carried out with the course's tools determines whether and how they opt in. For Mara, the earlier experiment does not settle the question.